A benchmarking script for a math-puzzle app loops over a list of model IDs on Claude Models on Google Cloud (Anthropic managed). Partway through, the call for `claude-mythos-5-1` comes back as not found, and the developer rechecks the spelling three times.

The ID is spelled correctly. The Claude Mythos models have limited availability on this offering: Claude Mythos 5.2 (`claude-mythos-5-2`), Claude Mythos 5.1 (`claude-mythos-5-1`) and Claude Mythos 5 (`claude-mythos-5`). A request for any model that the caller's Anthropic organization doesn't have access to returns a 404 `not_found_error`, so a valid ID can still produce that error.

The organization in question is the one created for the Google Cloud project, which is separate from any other Anthropic organization the company has. The script should record a 404 `not_found_error` for such a model and move on to the next ID.